**Retrieve a Memory (Claude API on Amazon Bedrock, beta)**

Retrieve a Memory is the beta Claude API operation on Amazon Bedrock that fetches one memory out of a memory store. A memory is a text document kept at a path inside the store. The operation uses the GET method, and its route names both the store and the memory:

```
GET /anthropic/v1/memory_stores/{memory_store_id}/memories/{memory_id}
```

A successful call answers with a single `BetaManagedAgentsMemory` object. The documented example request sends the header `anthropic-beta: managed-agents-2026-04-01`.